An infrastructure engineer hosts Claude Code sessions on company machines. Her setup script fetches from a mirror stored in a folder on the same host, and after an upgrade that fetch began failing. A helper program configured in shared git files also stopped being called.

Both symptoms match a change to the self-hosted runner in Claude Code 2.1.280 (September 22, 2026). Git running in the runner's lifecycle hooks was changed to ignore hook folders and programs named in the runner's shared git files, which explains the skipped helper. Local-path and `git://` remotes used there began to need `GIT_ALLOW_PROTOCOL`.

Her mirror is a local-path remote, so she has to set `GIT_ALLOW_PROTOCOL` for git in those lifecycle hooks. She should also rework any step that depended on hook folders or programs named in the shared git files.